**Q: I have a few terminals open and one says "Could not refresh your login because another Claude Code process is refreshing it (or exited mid-refresh)". So my login was rejected?**

No, this message doesn't mean a rejection. Your saved claude.ai login had expired and was due for renewal. Claude Code processes on one machine share a refresh lock, and another process was holding it, or had exited and left it behind. While your session waited, the refresh made no progress, so Claude Code stopped the request before sending it.

Wait a minute and retry. If the other process finishes the refresh in the meantime, this session picks up the renewed login.